Turning a question into a computed result, a chart or a written analysis without leaving a Messages API conversation requires a place where Claude can run code safely. On the Claude API, that place is a secure, sandboxed container. A supported model such as `claude-opus-5-6` judges for each request whether code would help, does the work in the container if so, and reports back with the charts, calculations or analysis produced. Developers get this behavior by adding the code execution tool to the request.